To see how outreach is going, a Claude user can track sent emails, opens, and replies for each Apollo email sequence. Putting more contacts into a sequence that already exists is possible too, with one condition: it happens with the user's confirmation. Both the confirmed additions and the per-sequence tracking come from the Apollo.io connector in the Claude marketplace.